**Q: I've run a lot of studies, and rare but serious problems often get buried. Am I right that Anthropic's synthesize-research skill still treats a low-frequency, high-impact finding as important?**

You are right. The priority matrix in the synthesize-research skill, part of the product-management plugin in anthropics/knowledge-work-plugins, sorts findings by frequency and impact into four groups:

- **High frequency + high impact:** top priority findings.
- **Low frequency + high impact:** important for specific segments.
- **High frequency + low impact:** quality-of-life improvements.
- **Low frequency + low impact:** note but deprioritize.

A rare, serious problem lands in the second group, marked as important for specific segments. The only group the matrix says to deprioritize is the one that is low on both measures, and even those findings are noted.